A cached read at $0.25 per million tokens, set against a regular input price of $10, works out to 2.5% of the base rate. Putting content into the cache costs more than regular input does: $12.50 per million tokens for the 5-minute write and $20 per million for the 1-hour write. These are the prompt caching prices of Claude Fable 5.1 (`claude-fable-5-1`), and a cost estimate for another Claude model needs that model's own figures.